Execution is still real work, yet the limit on what a single person can ship had risen dramatically, in the account of Zapier engineer Larisa Cavallaro. For her, clarity about the goal and the ability to steer toward it had become more important than mastering each step. The gap from "having an idea" to "shipping something" had collapsed, she said, describing her experience as an AI Automation Engineer using Anthropic's Claude Cowork.